**Can the Enterprise Admin Console hold our `permissions.allow` list for Claude Code? And the default permission mode?**

Neither one. Four things in this group are beyond the console: allow rules (`permissions.allow`), the default permission mode, `agent`, and `skillOverrides`. The console's JSON does accept restrictions such as `permissions.deny` and `permissions.ask`, but the four settings above need managed settings on the developer's computer. If you depend on any of them, keep managed settings beside the console. The values on the computer then stay in force after the developer signs in to your organization. That behavior requires Claude Code 2.1.337 or later, so check the version on those computers.